**Q: Company standard says every API error gets rewrapped in our own JSON envelope. Claude Code only looks at status codes anyway, doesn't it?**

It looks at more than that. Claude Code's automatic recovery matches on error wording, so an LLM gateway that wraps upstream errors in its own envelope breaks that recovery. The gateway, which forwards Claude Code's requests to the model provider, must return upstream errors unmodified.

One exception exists. Wrapping doesn't break recovery when the envelope's message carries one of the `capability_rejected:` tokens, which a Claude apps gateway substitutes for cloud providers' error wording. Unless your envelope's message includes one of those tokens, exempt Claude Code traffic from the rewrapping rule.